**Q: I figured every small prompt tweak is worth testing, since the eval will tell me whether it helped. Isn't that the whole point of having an eval for my Claude app?**

Only for changes the eval can see. An eval has a noise floor: the amount the score moves between runs from randomness alone. If a change's true effect is smaller than that floor, the decision to keep or revert it is made largely by chance.

When hill-climbing a Claude-powered app, spend a round only on a change whose effect can clear the floor. That applies whether an analyzer subagent proposes the change or you write it yourself. One exception is a fix the app's owner asked for by name: it still gets its round, with a note if it is expected to land inside the noise.